spiffe-helper, a sidecar utility, keeps a workload's JWT-SVID (its SPIFFE identity token) in a file that the Anthropic SDK reads. Of the two ways to supply that token for Claude API authentication, this one needs the least code and is available in all SDK languages. The other is a token provider, which fetches from the SPIFFE Workload API directly, makes spiffe-helper unnecessary, and depends on a Workload API client library in the application's language. Java applications are limited to the file, since the Java SDK takes no token provider.